Get Review Item is an endpoint of the beta Compliance API on the Claude platform. It fetches a message that Anthropic flagged for the caller's organization to review, and the result includes both the request and the response. The message is identified by `item_id` in the path. If it was recorded with a user profile, that profile's ID has to be sent in the `anthropic-user-profile-id` header.

```
GET /v1/compliance/review/items/{item_id}
```